**Where per-message effort runs**

Per-message effort, which changes Claude's effort level mid-conversation through a `system` message, has beta status everywhere it is offered: the Claude API, Amazon Bedrock, Amazon Bedrock (`bedrock-runtime`), Claude Platform on AWS, Claude Models on Google Cloud in both Anthropic managed and Google managed forms, and Microsoft Foundry. Model coverage varies by platform. Amazon Bedrock's Messages API, for example, lists Claude Fable 5.1, Claude Mythos 5.1 and Claude Opus 5.5, while the Claude API lists ten models.